A server written for the JVM, in Python or in Node can each be used with the Kotlin tutorial client for the Model Context Protocol (MCP); the server file is simply passed as the argument, whether it ends in `.jar`, `.py` or `.js` (for example `build/index.js`). There are two ways to launch the client with that argument. One is Gradle's `run` task with `--args`. The other is to build with `./gradlew build` and start the resulting `build/libs/kotlin-mcp-client-0.1.0-all.jar` through `java -jar`.

```bash
# Directly with Gradle
./gradlew run --args="path/to/server.jar"

# From the built JAR
./gradlew build
java -jar build/libs/kotlin-mcp-client-0.1.0-all.jar path/to/server.py
```